Who administers the encryption key when you build an Amazon S3 bucket yourself for Enterprise Frontier Safeguards (beta) customer-owned storage? Your own AWS account does, under a policy that also permits Amazon S3 to call `kms:GenerateDataKey` for this account and this bucket. S3 Inventory relies on that permission to deliver its daily reports. Both grants come from the CloudFormation template's key policy, which you copy onto a symmetric, single-region KMS key with rotation on, created in the same AWS account and region as the bucket.